**`mcpdo tools/call --task` blocks until completion**

`mcpdo tools/call --task` makes a task-augmented call on a legacy MCP connection, but the command does not return early. It blocks until the task finishes and then prints the final result.

```bash
mcpdo @my-server tools/call --task start_job size:=large
```

A task can reach the `input_required` state partway through. When that happens, `mcpdo`, the experimental client shipped with the MCP Inspector, treats the task's question like any other elicitation, meaning a question that a server asks mid-call.